Running and analyzing an organisation through natural language is what a user of the Oneteam Employee Experience Platform gains once Claude has native access to that platform. A condition applies throughout, since every tool acts on a single organisation of which the user is a member. The access comes from Oneteam's connector, which Oneteam lists in the Claude marketplace.